**Create key**, the wizard in the AWS KMS console, has six steps when you make a customer-managed encryption key (CMEK) for Claude Platform on AWS:

1. Configure key
2. Add labels, where you enter an **Alias** such as `anthropic-cmek`
3. Define key administrative permissions
4. Define key usage permissions
5. Edit key policy
6. Review, where you click **Finish**

When the wizard closes, open the new key under **Customer managed keys** and copy its ARN, which is needed to add the key in Claude.